A contractor is translating a client's Python agent into TypeScript. The Python version handled every session lifecycle event in one branch and switched on a single field, so he wrote one function typed to accept `SDKSystemMessage` and expected it to cover compaction, status banners and shutdown notices too.

The TypeScript Claude Agent SDK (`@anthropic-ai/claude-agent-sdk`) models these events differently. Only `"init"`, the session metadata for a run, is a subtype of `SDKSystemMessage`. Each of the others is its own type within `SDKMessage`, the union of message types that the SDK yields. That applies to `"compact_boundary"` (fires after compaction), `"informational"` (plain-text status banners from the loop) and `"worker_shutting_down"` (the host is exiting or Remote Control disconnected).

He should keep `SDKSystemMessage` for the `init` handler and write the function that handles all four events against `SDKMessage`.